A regional airline's platform team is preparing two Claude Enterprise keys. One is for a crew-roster report that only looks at teams, and the other is for a tool that reorganizes them. The developer wants each key to carry only the access it needs.

Teams like these are groups in the Admin API, served under `https://api.anthropic.com/v1/organizations/rbac_groups`. Each request needs an Enterprise Admin API key whose scope matches the call:

| Action | Scope |
| --- | --- |
| Get a group, list its members | `read:rbac_groups` |
| Create, rename or delete a group | `write:rbac_groups` |
| Add or remove a member | `write:rbac_groups` |

The roster report's key gets `read:rbac_groups`, and the reorganizing tool's changes need `write:rbac_groups`. A key with the read-only `read:org_audit` scope can also call the group `GET` endpoints. Groups exist only for Claude Enterprise (claude.ai) organizations, and Claude Console organizations have no group endpoints.